**Which does more work per coding task, Claude Opus 5.5 or Claude Sonnet 5.5? I'm estimating token volumes.**

The effort level on Opus 5.5 decides it. Anthropic compared both on a 478-problem subset of the SWE-bench Pro coding benchmark, with Claude Sonnet 5.5 at its default, `high`.

With `low` effort, Claude Opus 5.5 did less: a little over half of Sonnet 5.5's output tokens and a little over a third of its cache reads (prompt tokens served from the prompt cache).

With `medium`, its default, Claude Opus 5.5 did slightly more work per task than Sonnet 5.5. It solved about 5 percentage points more of the problems for about twice the cost.

Each setting pools two runs, and scores on this subset are not comparable to the public leaderboard.